`claude_code_self_hosted_orchestrator_connected` is a Prometheus series from the Claude Code self-hosted orchestrator that reflects the result of its latest poll. The value is `1` when the most recent poll succeeded. After any failed poll it drops to `0`, whatever kind of failure occurred. The orchestrator is the optional autoscaling process that starts runners as cloud sessions queue, in self-hosted environments, which are in public beta on Team and Enterprise plans.